Claude Opus 5, Claude Sonnet 5 and Claude Haiku 4.5 respond differently to the same prompt asking for a two-sentence definition. Opus 5 takes the longest and reads the most polished, but that polish is wasted on so small a task. Sonnet 5 tightens the writing up a little. Haiku 4.5 returns a very competent two-sentence answer, often in under a second, which makes it a very good fit for this kind of request.